**Code review: a provisioning script for Claude API service accounts**

The script under review creates a service account, a named workload identity that federation rules target:

```bash
curl https://api.anthropic.com/v1/organizations/service_accounts \
    -H 'Content-Type: application/json' \
    -H 'anthropic-version: 2026-10-21' \
    -H "Authorization: Bearer $ANTHROPIC_API_KEY" \
    -d "{\"name\": \"ci-deploy-bot\", \"description\": \"$NOTES\"}"
```

**Credential (blocking).** The pull request says that `ANTHROPIC_API_KEY` holds the team's Admin API key. Create Service Account does not accept Admin API keys. Whatever the variable is called, the Bearer value has to be an OAuth access token with the `org:admin` scope.

**Description length (blocking).** `$NOTES` is read from a file of unknown size. The `description` parameter is free text capped at 2000 characters, so check the length before sending. The parameter is optional and also accepts null. When there are no notes, drop it and send the minimal body, `{"name": "ci-deploy-bot"}`.

**Error handling (requested).** The script ignores the response. This endpoint can answer with HTTP 403 and the code `sandbox_egress_restricted`. That code is found in the body at `error.details.error_code`, so log that field along with the status. The general HTTP errors that any method can return are possible too, which calls for a default branch rather than a check for this one code alone.

**Version header (no change needed).** A comment asks whether `anthropic-version: 2026-10-21` can be removed. The header is optional on this endpoint, so the call is valid with or without it.